Someone on a warehouse operations team wants every warning about a dwindling item to answer two questions at a glance: how much is left, and has anyone ordered more? The notify-templates skill in Anthropic's StockPilot workshop (anthropics/cwc-workshops) has a low-stock Slack alert built that way:

```
:warning: *Low stock* — {{sku}} ({{product_name}})
On hand: {{on_hand}} · Reorder point: {{reorder_point}} · Days of cover: {{days_cover}}
{{action_line}}
```

The first line identifies the item by SKU, its stock code, and product name. The second carries three figures: on-hand quantity, reorder point and days of cover. The last line, `action_line`, takes one of two forms. When a purchase order (PO) has gone out, it reads `PO {{po_id}} placed for {{qty}} units (ETA {{eta}})`. Otherwise it reads `Awaiting review — {{reason}}`. The skill intends this template for a task about a single SKU.